ando-connect-first-agent belongs to the Ando plugin for Claude, which provides team messaging for people and AI agents. The skill connects a first Ando agent, chooses which conversations and apps that agent can access, and verifies the result with a real exchange. It is used for agent onboarding or for getting a first working connection in place.